# How to set up a headcount reconciliation in Claude Cowork

Claude Academy lists "Reconcile headcount" as a 10-minute Finance use case for Claude Cowork. Its goal is to get three records agreeing on who is on the books: the HRIS (human resources information system), the budget, and the general ledger (GL).

**1. Connect your tools.** Add one connector for each system Claude should use. You control permissions and access for all of them.

- Gusto supplies the active roster by cost center, employment type, and start date.
- NetSuite supplies the period's payroll postings to the GL, by cost center.
- Google Drive is optional. It lets Claude read the approved headcount plan from the FP&A (financial planning and analysis) planning folder.

**2. Set the working folder.** Drag the Workday export, the headcount plan, and the payroll register into a single folder, such as `FY26-Close / Headcount / March`. Give Claude access to that folder in the Claude desktop app. Claude reads its inputs there and writes the finished reconciliation back to the same place.

**3. Create a project from the headcount folder.** The project keeps your cost-center map and your rules for telling full-time-equivalent (FTE) employees from contractors attached every month.

**4. Send the prompt.** With the folder shown in Cowork's chat bar, paste this:

```text
Reconcile March headcount across the Workday roster, the FY26 plan, and payroll in the GL. Match by cost center and employee ID, list every difference (unplanned hires, budgeted heads still open, roster entries with no payroll, contractors miscoded as FTE), and write the reconciliation by cost center to the close folder.
```